Reasoning from the first half of a chat can be unavailable in the second half even though the application sent all of it along untouched. On the Claude API, this can happen when the later requests go to a different Claude model: the API removes any thinking block, meaning a block of Claude's earlier reasoning, that the current model is unable to read. Only some changes of model preserve the reasoning, so an application should not assume continuity of thinking after a model switch.